When a teacher uses AI, the teacher remains the one steering, and personal values are what keep it that way. A reflection question in Lesson 8 of Claude Academy's AI Fluency for K-12 Educators course asks which principle or boundary will do the most to keep the educator in the driver's seat. The course sums up the idea in one line: "AI is not the pedagogy—you are."